The Drata plugin for Claude covers vendors with six tools named on its Claude marketplace listing. `Drata_createVendor`, `Drata_getVendor` and `Drata_deleteVendor` create, get and delete a vendor in the Drata platform. The remaining three are list tools: `Drata_listVendors` for vendors, `Drata_listVendorDocuments` for vendor documents, and `Drata_listVendorSecurityReviews` for vendor security reviews.